# Prompt review: moving a UI generator to Claude Opus 4.8

The prompt under review drives a tool that generates front ends, and it was written for an earlier model.

**Comment 1: the long aesthetics block.** It comes from the lengthier snippet in the frontend-design skill, which Anthropic recommended for earlier models to avoid the generic patterns users call "AI slop". Claude Opus 4.8 needs less frontend design prompting and produces distinctive, creative front ends from more minimal guidance. This shorter version works well together with the techniques for design variety:

```text
<frontend_aesthetics>
NEVER use generic AI-generated aesthetics like overused font families (Inter, Roboto, Arial, system fonts), cliched color schemes (particularly purple gradients on white or dark backgrounds), predictable layouts and component patterns, and cookie-cutter design that lacks context-specific character. Use unique fonts, cohesive colors and themes, and animations for effects and micro-interactions.
</frontend_aesthetics>
```

**Comment 2: variety through `temperature`.** The tool previously depended on `temperature` to vary its designs. On Claude Opus 4.8, ask for proposals before any building starts. Request 4 distinct visual directions tailored to the brief, each given as background hex, accent hex, typeface, and a one-line rationale. The model should then ask the user to pick one and implement only that direction. Runs then differ meaningfully, and the user controls the result.

**Comment 3: the target audience.** Most requests to this tool are for dashboards and enterprise apps. The cream-and-serif default of Claude Opus 4.8 fits those poorly, as it does dev tools, fintech, and healthcare. It suits editorial, hospitality, and portfolio briefs, so the proposal step matters for this tool's typical request.